**`CacheableResult` in MCP**

`CacheableResult` is an interface that the 2026-07-28 revision of the Model Context Protocol (MCP) specification introduced (SEP-2549). It made two fields required on results of `server/discover`, `tools/list`, `prompts/list`, `resources/list`, `resources/read` and `resources/templates/list`:

- `ttlMs`: a freshness hint in milliseconds, which lets clients cache responses and reduce polling.
- `cacheScope`: either `"public"` or `"private"`, controlling whether shared intermediaries may cache the response.

Both fields complement the existing `listChanged` notifications.